WideSearch data in Anthropic's cost-and-intelligence guide for Claude Platform comes from two runs that should be kept apart. The larger, on August 1 to 2, 2026, covered 200 of the benchmark's broad web-research problems with 3 runs per configuration. The smaller followed on August 3 to 4, 2026, with 20 problems and 3 runs per problem, and it is the one behind the cost-concentration chart.